**Q: A coworker recommended the Claude Code team's "What We Shipped" webinar. I've used Claude Code for a while, and I assumed it would just be someone reading out a list of new features. Is that all it is?**

No, new features are one of three parts. Anthropic's webinar "What We Shipped: Feature Updates, Tips, and Live Q&A with the Claude Code Team" includes a walkthrough of recent Claude Code features and improvements, and that walkthrough comes with context on why the team built them and how to adopt them. A second part offers practical tips and tutorials taken from the workflows the team actually uses day to day. The third is a live Q&A, where attendees bring questions and get answers directly from the people building the product.